# How to prepare train traces for an analyzer subagent

When hill-climbing a Claude-powered app on an eval, proposed changes usually come from an analyzer: a subagent, spawned with the Claude Code Task tool, that reads transcripts from the previous round. The eval cases are divided into a train split, which may be read, and a held-out test split, which is only scored. These steps prepare trace files for the analyzer.

**1. Keep binary data out of the trace text.** Raw base64 and binary blobs inflate the file and display as noise. Have the runner write each image or binary payload to its own sidecar file.

**2. Reference the sidecar where the payload occurred.** At that point in the turn, insert markdown. Images use this form, with the path relative to the flow root:

```
![](<path from flow root>)
```

Anything other than an image gets an ordinary link. The report can then display a thumbnail, and the analyzer can open the real file. Reserve a bare placeholder such as `<[binary: 12kB]>` for payloads that are not worth keeping.

**3. Select the train files by ID.** The runner writes a trace for every case, test cases included, so the `traces/` directory as a whole is never handed over. Take the previous round's files matching this pattern, where `vN` is that round's directory and `<k>` is the repetition number:

```
vN/traces/<id>_rep<k>.json
```

Keep only those whose `<id>` appears in `_state.json.train_ids`. Either list the exact paths or copy the files to a scratch directory.

**4. State the boundary.** Tell the analyzer to read nothing else under `traces/`.

**5. Start a new analyzer every round.** Delegating the reading to a fresh subagent stops transcript content from piling up in the context of the outer session that runs the loop.